**Comparing `scapegoat` and `test-audit` in the Scapegoat plugin for Claude**

The Scapegoat plugin in the Claude marketplace includes two named components. As its listing describes them, one deals with changes being made and the other with tests already written.

| | `scapegoat` | `test-audit` |
|---|---|---|
| Works on | Every change and each task | Tests that already exist |
| Scope | The task at hand | A diff, a file or a whole suite |
| Method | Eight gates, run in order | One verdict per test, with the reason |
| Stated aim | The same nitpick is never said twice | A suite loses its noise |

The `scapegoat` component measures every change against the owner's standard. It takes a task through eight gates, or stages, in sequence, beginning with mandate, evidence and precedent, continuing with proof and substance, and reaching ripples and diff as the sixth and seventh.

With `test-audit`, the result is a judgment on each individual test. Four verdicts are possible: keep, merge, rewrite or delete. Each one comes with its reason. The word "diff" turns up on both sides in different roles: it is the name of the seventh gate in `scapegoat`, and it is one of the three scopes that `test-audit` can examine.

Beyond the two components, the listing names controls on changes themselves. A guard refuses any edit that crosses one of the plugin's hard lines, which are rules such as "test first." A separate check makes sure that no change ends without a commit message and a tag.